How much work is repeated for a new project depends on whether the Marketplace subscription is already in place. The first time, you subscribe, enable the services, set up the Anthropic organization and open the Claude Console. For another project, only the last three are done again in that project: services, organization, Claude Console. This is the four-step account setup of Claude Models on Google Cloud (Anthropic managed), the Claude API that Anthropic runs and Google Cloud bills.